After a planning meeting, Tobias, a scrum master at a game studio, has a page of notes: two new tasks to record, several tasks whose urgency changed and a few that moved to the next two-week cycle. The tasks sit with different teams in different areas of the studio's tool.

The studio uses Craft.io, a product management platform listed in the Claude marketplace, and its integration for Claude has a backlog management capability. According to the listing, it creates, updates and prioritizes work items across all of a user's workspaces. The details it covers include statuses, priorities, sprints, labels and custom fields. Tobias's notes fit within that list: the new tasks are items to create, the changed urgency is a priority update, and the moved tasks are sprint changes. Since the capability spans all his workspaces, the split between teams falls within its scope.